**Q: Since the commerce-agents merchant agent runs on Bedrock, its hosted code sandbox for analysis should run there too, right?**

It won't. In anthropics/commerce-agents, merchant deployments with `enable_analysis` on can use hosted code execution, controlled by `analysis_use_code_execution`. That option mounts the `code_execution_20260120` server tool, meaning a tool the platform serves rather than one your infrastructure runs. The Anthropic API serves it, and so does a Microsoft Foundry deployment hosted on Anthropic. Other Foundry deployments are excluded, and it is not available on GCP Vertex AI, AWS Bedrock, or an in-house gateway.

On Bedrock, merchant analysis can still go through `MerchantBackend.execute_analysis_query`, which runs in your own infrastructure and is supported on every platform.